**Error codes starting with `slack_channel_set_up_`**

Any Claude Tag API error code that begins with `slack_channel_set_up_` reports a partial result: the Slack channel was set up, but the settings sent with it weren't saved. Correct the settings and send the request again. The code is found in `error.details.error_code`. The Claude Tag API, which sets up Slack channels for Claude with `POST /slack_channels`, is in beta and available to organizations on a Claude Enterprise plan.